**Signature, issuer, audience and expiry all pass on the Claude Tag token. Surely it's from my company's agent, then?**

No. A single issuer serves every Claude Tag organization, so a Federated agent access identity token can pass those four checks and still belong to someone else. The subject check closes that gap, and JWT and OIDC libraries don't perform it for you.

The strongest form accepts only `sub` values matching your own agents' full subjects; a gateway's list must also include the **Control subject**. At minimum, require that `sub` start with your organization's **Subject prefix**, including the `/agent/`, or that `tenant` equal your organization ID. That minimum accepts every agent in your organization, including those in channels created later.